AI Fluency for Scientists (beta) on Claude Academy has learners build three things during the course. One is a workspace where Claude already knows their research, so they stop explaining it. Another is an agent that finds the new papers in their field and reports to them every week. The last is a benchmark of five tasks that shows whether a new model is better at their own work.